A developer running a sales-research product has been cloning her agent definition for every new customer, only so that each copy can use that customer's logins. Changing the product's behavior now means editing hundreds of near-identical agents.

Claude Managed Agents (beta) separates these two concerns. A vault is the set of third-party credentials belonging to one end user, and the reference to a vault is a per-session parameter. She can therefore keep a single `agent` resource that describes the product and supply the right customer's vault ID each time she creates a session. The product is managed at the granularity of the `agent` resource, while users are managed at the granularity of the `session` resource. Onboarding a customer means creating a vault with their credentials, with no need for another agent.